For half an hour, a property manager named Tobias has worked through his tenant-deposit review with Claude. He pulled the files, made the calls and corrected Claude twice. Now he says, "Make this a thing I can just ask for," and braces for a long questionnaire.

The `build-agent` skill in Anthropic's Small Business plugin tells Claude not to put him through one. Of its two starting points for turning a task into a reusable skill, it calls this one the best: the owner has just done the task in the conversation. The transcript is then the specification, and Claude is told to extract it rather than re-interview him. Tobias's two corrections matter most. The skill treats corrections as the most valuable part of the transcript, "because they encode judgment the owner would never have thought to state."